A customer-support agent for a furniture retailer looks up an order, checks the courier and then drafts a reply. Between lookups, the developer's loop tidies the history by moving all of Claude's reasoning to the end of each message. The next call is rejected:

```text
messages.{i}.content.{j}: `thinking` or `redacted_thinking` blocks in the latest assistant message cannot be modified. These blocks must remain as they were in the original response.
```

When thinking runs in a tool loop on the Claude API, the application has blocks to send back. This 400 error means a thinking block was edited, reordered or dropped from a run of blocks. The block can be in any assistant turn, although the message says `latest`. The loop should return every assistant turn exactly as received.

Anthropic's Thinking with tool use reference covers the blocks to send back, changes during a turn, tool choice, and where thinking appears.